"Show on Explore" is the setting that a creator makes sure is on when ready to share an artifact with their company on Claude's Explore page. An artifact is something made by describing it to Claude, like a dashboard. Sharing can be undone: anyone can take their own work off the page, and an organization's owners can remove anything.